Fetching a plugin version's `.zip` from a shell takes one `GET` request with the key as a Bearer token and an `anthropic-version` header:

```bash
curl https://api.anthropic.com/v1/organizations/plugins/$PLUGIN_ID/versions/$VERSION/content \
    -H 'anthropic-version: 2026-10-21' \
    -H "Authorization: Bearer $ANTHROPIC_API_KEY"
```

The key is an Admin API key with `read:plugins` or `read:org_audit`, or a Compliance Access Key with `read:compliance_org_data` while the Compliance API is enabled. This command invokes the Download Plugin Version Archive endpoint of Anthropic's Plugins API, limited to Claude Enterprise organizations.